A cost basis recalculation in TRES Finance can cover all assets or a chosen few. For a few, Claude passes their asset class IDs as an array:

```json
{"assetClassIds": [42, 88]}
```

For all of them, it sends `null` or leaves the argument out. Under the tres-cost-basis skill neither can run until the organization has a strategy such as FIFO or LIFO, which the user has to pick when one is missing. The call that begins the run, or begins it again, is `triggerCostBasis(assetClassIds: [Int])`, and its result field is `success`.